While tidying proxy rules, an engineer at a logistics company spots an Anthropic address in the allowed list. His company sends its Claude traffic to Google Cloud, so he wonders whether he can delete the entry. The address is `pivot.claude.ai`, the host of the Claude for M365 add-in, and it must stay: it is always required.

His company has a third-party (3P) deployment, where users sign in with Microsoft Entra ID and inference goes to a gateway, Amazon Bedrock, Vertex AI, or Microsoft Foundry. There, `pivot.claude.ai` serves the task pane UI, analytics, and telemetry. In a 1P deployment, where users sign in with Claude accounts and inference goes to `api.anthropic.com`, the same host also handles icon search through Microsoft's icon service, skill downloads, and the WebSocket relay for dictation audio.